Priya runs operations at a small design agency and has built something in Claude that her coworkers keep asking to borrow. She wants one place where they can all pick it up, and she wonders whether her company's plan allows that.

Anthropic's claude.com changelog entry "Publish skills and plugins to your organization's library" covers her case. It announced that members can publish a skill or plugin they built to their organization's library in Claude. Availability depended on the plan. At the time of the announcement, the feature was generally available on the Team plan, and it was set to come to the Enterprise plan on September 18. Priya's agency is on Team, so the feature was already available to it. A friend of hers at a company on Enterprise would have had to wait for the September 18 date.